`display` is a field inside the `thinking` parameter of the Claude Messages API. Setting it to `"summarized"` gives thinking blocks (the response content blocks of type `"thinking"`) text that an application can print. In the Python SDK, combined with adaptive thinking on a model such as `claude-opus-5-6`, the argument to `client.messages.create` looks like this:

```python
thinking={"type": "adaptive", "display": "summarized"}
```

The text is then read from each thinking block's `thinking` attribute.